**A project built from the parent Controls folder**

A project created from the parent Controls folder is the setup to use in Claude Cowork when several processes will be documented in one controls cycle. The parent folder is the one holding process folders such as `Controls / Order-to-Cash`. Basing the project on it keeps the risk and control matrix (RCM) template and the team's house style attached as the work moves from one process to the next.